**Q: The clinician wrote "probable" next to a diagnosis in an outpatient note. That's close enough to put on the claim, right?**

Not under Anthropic's icd10-cm-skill, which is part of the Claude for Healthcare plugin. It says that uncertain diagnoses, the ones marked "probable", "suspected" or "rule out", are never coded in outpatient coding. The presenting symptom is coded instead.

A related exclusion covers the patient's past. Conditions that appear in the note only as history, and that were not treated at this visit, also stay off the claim. Both rules fit the skill's principle that an outpatient claim reflects the encounter rather than the patient's chart.